**Volunteers first**

Eight volunteers at a greenhouse-automation company agreed to try a new prompt filter before their colleagues do. The developer considered excluding every other role one by one. Inference hooks, the Claude Enterprise feature that holds prompts for your AI security server's verdict, have a direct setting under **Who is inspected**.

1. Turn on **Limit by role**.
2. Remove all excluded roles, because an organization uses exclusions or selected roles, never both.
3. Set **Inspect** to **Only selected roles**, then choose the volunteers' role in the dialog box that opens.
4. Later, add or drop roles in the role selector under **Inspect**.

Only members set to **Custom roles** who are assigned a selected role are inspected. A developer set to **Owner** or **Primary owner** is not, so have a volunteer send the test prompts.